An IT asset clerk wants to sync the company's Zoom hardware into a spreadsheet without changing anything. One permission looks right by name, but its description says "Manage device", and she hesitates.

That permission is `device:read:admin`, a Zoom classic OAuth scope, and its list of associated APIs settles the doubt. In the classic-scopes reference of the partner-built Zoom plugin for Claude (anthropics/knowledge-work-plugins), all five entries are Get or List calls:

- List devices
- Get device detail
- Get Zoom Phone Appliance settings by user ID
- Get ZPA version info
- Get ZDM group info

Her sync can call List devices for the inventory and Get device detail for each row. The calls that add, change, assign or delete devices are listed under a different scope, `device:write:admin`.